**`ldd` on the Claude Code binary (Linux)**

`ldd` checks the Claude Code binary for missing shared libraries on Linux, and piping it through `grep` keeps only the missing ones:

```bash
ldd "$(command -v claude)" | grep "not found"
```

The command assumes `claude` is on your PATH. If it shows missing libraries, you may need to install system packages. Alpine Linux and other musl-based distributions have an additional possibility to look into: a musl or glibc binary mismatch.